**Delivering `managed-mcp.json`**

`managed-mcp.json`, the Claude Code file that gives administrators exclusive control of MCP servers, is a standalone file. For that reason it cannot be delivered through server-managed settings and has to be written to a system path on the machine. An administrator who prefers to deliver MCP servers through managed settings uses `managedMcpServers`, which provides servers without exclusive control.